**A public link to a Claude artifact stopped working**

On a Team or Enterprise plan, a link shared as "Anyone with the link" can go dead because an owner disabled External sharing. Such links stay unusable until that setting is enabled again, apart from artifacts an owner has individually allowed. Owners also have a narrower control, which is removing outside access from one specific artifact, so a single Claude artifact can lose outside access without the organization-wide External sharing setting changing.